The plugins, repositories, credentials, domains and targets of a Claude Tag bundle are addressed below that bundle's own path, `/v1/organizations/claude_tag/bundles/{bundle_id}/`, so every such endpoint contains a bundle ID. Anthropic's Rust SDK mirrors this nesting in beta with five accessors chained after the bundle resource. A program calls `plugins()`, `repositories()`, `credentials()`, `domains()` or `targets()` on `client.beta().organization().claude_tag().bundles()`.

```rust
// GET /v1/organizations/claude_tag/bundles/{bundle_id}/domains
// params is a DomainListParams
client.beta().organization().claude_tag().bundles().domains().list(params).await
```